Oversized sessions get left out of risk detection checks on a self-hosted Claude Managed Agents server, and sessions are also left out when a check reaches a limit. Lost access to the model is another possibility if the shortfall keeps increasing. The page won't identify the affected sessions; it shows just a tally like **Last checked 6 of 9 sessions**. To get their names, search the server log for `session left out`, `session not reviewed`, `call failed`, and `no usable reply`.